**`url.full` on Anthropic SDK request spans**

`url.full` is the string attribute that holds a request's URL on the OpenTelemetry spans the Anthropic SDK emits for requests. It is made of `url.scheme`, `server.address`, the port when the client's base URL has one, `url.path`, and `url.query`. In metadata-only mode, `url.full` is absent whenever that mode leaves out `url.query`, which happens when the query has a sensitive parameter, such as `email`.